**Recognizing IDs in legacy Claude Enterprise cost data**

An ID like `"U0123ABCDEF"` identifies a Slack member rather than a claude.ai user, and it appears as `claude_tag_user_id` for Claude Tag, the Claude product in Slack. A string such as `"C0123ABCDEF"` is a Slack channel, found in `slack_channel_id`. The team value `"rbac_group_012rppKaSVsmTo6NqRDXQXNF"` goes in `rbac_group_id`, and `"org_013FP9SaFPBg7Kw7fetjn6cF"` is the top-level `organization_id`. All are example identifiers from the Claude API's `GET /v1/organizations/analytics/cost_report`, available on Claude Enterprise plans with the `read:analytics` scope. That report is legacy; `GET /v1/organizations/analytics/cost` serves new integrations.